While testing his open-source project's workflows over a weekend, a hobbyist developer finds what looks like a security flaw in the GitHub automation that responds when someone mentions @claude in a comment. He reproduces it, confirms it is real, and wonders where to send the details.

That automation is Claude Code Action, from the repository anthropics/claude-code-action. Its security policy, the SECURITY.md file, says that Anthropic's security program is managed on HackerOne and asks that any validated vulnerability in the action's functionality be reported through the HackerOne submission form. The request covers validated vulnerabilities, which matches his case because he has already confirmed the flaw. The form is at:

https://hackerone.com/4f1f16ba-10d3-4d09-9ecc-c721aad90f24/embedded_submissions/new

He opens that address and files his report there.